Planning a film festival scouting assistant, its lone developer budgets two weeks for plumbing: code to run searches for new short films, code to download directors' pages, and code to hand everything back to Claude.

The Claude API already covers that work with web search and web fetch. Both are server-side tools, meaning that they run on Anthropic's infrastructure and the application executes nothing itself. The developer's job is to include the two definitions in the request:

```json
{
  "tools": [
    { "type": "web_search_20260318", "name": "web_search" },
    { "type": "web_fetch_20260318", "name": "web_fetch" }
  ]
}
```

With those entries in `tools`, Claude handles the queries, the page fetching and the processing of results automatically. This differs from a user-defined tool, where the application has to execute each call and send the result back.